**Stopping one machine's update from removing a shared Claude Code binary**

On shared network storage, a single machine that auto-updates an npm installation of Claude Code deletes the executable that sessions elsewhere depend on. Preventing this takes more than setting `DISABLE_AUTOUPDATER`, which leaves the commands `claude update` and `claude install` available to users. New versions should come from the administrator's own tooling, with Claude Code's own updating switched off. The setting for that is `DISABLE_UPDATES`.